To have Claude repeat a job on a trigger or schedule, a member of a Slack channel running Anthropic's On-Call Kit pastes or says the request in that channel, for instance "post the handoff Monday 9am" or "watch #ci-alerts". The kit's name for the resulting standing task is a routine. Listing or disabling routines is open to everyone in the channel. They are also listed in the document Slack attaches to a channel, called a canvas, where the kit can optionally keep its weather status report as well.